**Which model reviews the big uploads**

An IT lead at an engineering consultancy pays the inference bill and wants to know which model checks the firm's longest skills. The firm runs Claude Desktop on third-party (3P) with skill scanning on, so a Claude model on its own provider reads what users upload.

For a larger skill, meaning one with a text file over 100 KB or over 400 KB of text in total, Claude Desktop chooses among the models that allow larger skills. It prefers them in this order:

1. Claude Opus 5.6
2. Claude Opus 5.5
3. Claude Sonnet 5.6
4. Claude Sonnet 5.5

The firm lists Claude Opus 5.6 and Claude Sonnet 5.5, so Claude Opus 5.6 is preferred. On machines older than Claude Desktop 19.56994.0, only Claude Opus 5.5 and Claude Sonnet 5.5 allow larger skills, which leaves Claude Sonnet 5.5.